A data engineer has a coding agent that maintains warehouse pipeline scripts. She changed it so that Claude Fable 5.1 can send a helper agent off to investigate a failing transform and move on right away. That left a gap: the launch call has already returned by the time the helper finishes, so its findings have nowhere to go.

With non-blocking subagents, which are helpers that run while the lead agent keeps working, the findings reach Claude Fable 5.1 through the conversation. The harness passes each subagent's result back to the lead in a later `user` message once that result is ready. Her harness therefore collects the report on the failing transform when the helper completes and places it in a `user` message on a subsequent request. The setup also includes a separate tool that the lead can call to wait for a result.